Attaching and detaching fail in their own way when the beta header is absent. The Admin API requests that set up External Storage (your customer-owned bucket for Enterprise Frontier Safeguards, in beta) return an error without the header, but attach and detach return a different one, which says that `inference_data_privacy` isn't a valid field. The wording names a field, yet the header is what to check. Should the same complaint show up with the header in place and Enterprise Frontier Safeguards access granted, take it to your Anthropic account team.